**A permission tool's rewritten input is refused**

Dmitri built a tool that answers permission requests for Claude Code, connected with `--permission-prompt-tool`. Sometimes it approves a call but rewrites the input first, and it returned the rewritten version in a field named `updated_input`. After an update those approvals were refused.

Claude Code 2.1.359 (January 5, 2027) changed `--permission-prompt-tool` to refuse an allow whose `updated_input` differs from the tool's input. A changed input must be sent as `updatedInput`.

Dmitri therefore renames the field in his allow response from the snake_case `updated_input` to the camelCase `updatedInput` wherever he alters the input. The refusal is triggered when the `updated_input` value differs from the input of the tool being approved.